**Once a conversation falls back to running without a message thread, do I leave the beta on and keep sending just the new messages?**

Neither. Without a thread, no stored conversation stands behind your request, so each turn carries the system prompt and everything said so far. In the hand-written Python pattern for message threads (beta) on the Claude Messages API, the fallback call omits both the `thread` field and the `message-threads-2026-08-12` beta:

```python
reply = client.beta.messages.create(
    model="claude-opus-5-6", max_tokens=16000, cache_control={"type": "ephemeral"},
    system=SYSTEM,
    messages=history + new_messages,
)
```

`SYSTEM` is your system prompt, `history` is your own copy of the earlier turns, and `new_messages` is the current input. Use this shape for every remaining turn of that conversation.